A data analyst at a travel company mentions that one of his prompts to Claude was turned away. Lena, who works on the compliance team, wants to find the record of it and to see whether other prompts were refused as well.

Her company uses inference hooks, the feature Anthropic announced in beta for Enterprise organizations on August 5, 2026. With inference hooks, each governed prompt across claude.ai, Cowork, and Claude Code is held until the organization's AI security server returns an allow or deny verdict. Every denial lands in the compliance Activity Feed, so that feed is where Lena should look. Because Anthropic says every denial goes there, the analyst's refused prompt appears in it, along with any other prompt that the server denied through inference hooks.